Setting `use_cache: false` tells web fetch, the Claude API's server-side tool for retrieving page content, to bypass its fetch cache. The option is accepted by `web_fetch_20260309` and later versions, which include `web_fetch_20260318`. It has two intended uses and no others: the user asks for fresh content, or the page changes quickly.